Deciding when to add or remove runners in a Claude Code self-hosted environment is the job of your orchestrator. An operator who wants a standing set of replicas and sizes it from each runner's Prometheus metrics is running what is called a fixed fleet. An operator who prefers to boot a runner for each session that is queued with none available uses on-demand runners instead. Runners execute Claude Code cloud sessions inside your network, and the feature is in public beta on the Team and Enterprise plans.